**Keeping the connect token away from a decrypting proxy**

A travel-booking company runs an itinerary MCP server and is connecting it to Claude Enterprise through an MCP tunnel. Its outbound proxy decrypts TLS, and the developer wants that proxy to see as few tunnel secrets as possible.

An MCP tunnel has two tokens that matter here, the setup token and the connect token. The option that fits is to exempt the tunnel client from inspection, which hides the connect token. The forward proxy then sees only the setup component's requests and its setup token.

This choice has two costs:

* Two hostnames need an exemption on the forward proxy.
* Tenant Restrictions, a network-level access control, don't apply to the exempt connections, because those connections carry no Tenant Restrictions header.

The developer takes both points to the network team before committing to the exemption.